An intern named Lena has set every Claude Code slash command she wrote to the most capable option, reasoning that it cannot hurt. Her mentor asks her to reconsider, and she wants to know what the usual guidance is.

The frontmatter reference in the plugin-dev plugin lists four best practices for the `model` field, which picks the Claude model that executes a command. Omit it unless there is a specific need, in which case the command inherits the conversation's model. Use `haiku` for speed when possible. Reserve `opus` for genuinely complex tasks. Test with different models to find the right balance. Lena therefore removes the field from most files, keeps `opus` only on her architecture analysis command, and tries this on a simple formatter:

```yaml
model: haiku
```